**Q: I assumed we'd need one set of groups for Claude Code and another for Cowork, with separate permissions in each. Is that how Claude Enterprise works?**

That assumption would double your work for nothing. A Claude Enterprise organization builds one group structure, and it spans every surface (each Claude product, such as Cowork or Claude Code) that your contract covers. A group is a named set of members, and the role you attach to it is a set of permissions that applies across each of Claude's surfaces. Whatever that role grants in one product doesn't have to be recreated for the next one. Design the groups once, around your people and boundaries, rather than product by product.